**Which bearer token to send to `claude.googleapis.com` for a deployment update**

Updating a Managed Agents deployment on Google Cloud (Anthropic managed) uses an `Authorization: Bearer` header, as the direct Claude API example does, but the value differs. The direct example sends `$ANTHROPIC_API_KEY`. The Google Cloud example of the beta Update Deployment endpoint sends a Google access token drawn from application default credentials:

```bash
-H "Authorization: Bearer $(gcloud auth application-default print-access-token)"
```

The shell fills in that token at call time by running `gcloud auth application-default print-access-token`.